`icd10_hierarchy`, `icd10_category` and `icd10_chapters` are the browsing tools of the ICD-10 MCP connector, listed in the Healthcare MCP Tool Reference of Anthropic's Prior Authorization Review Skill. `icd10_hierarchy` navigates parent-child relationships in the code tree to find more specific or broader codes. `icd10_category` browses codes by chapter, body system or condition type, for example "diabetes" or "circulatory". `icd10_chapters` lists all 21 ICD-10-CM chapters with code ranges and is a good starting point for orientation.